**Q: Can the recap of our last meeting go ahead of the Executive Summary in the estate brief?**

It can't. The estate-and-tax-brief skill in Anthropic's Claude for Financial Advisors plugin allows no content section before the Executive Summary. Only three things may precede it: the brief's title, a prepared-on or confidentiality line, and the standing not-legal-advice note, which goes directly above the summary because it frames everything under it. The summary itself is two or three plain-English sentences on the household's overall estate-funding picture. It is written from what the brief actually holds, so if a connected system never answered, the summary says so rather than describing a picture Claude couldn't see.